**Q: I already trusted the parent directory of my repo in Claude Code, so why does my SDK run still skip the MCP server's headersHelper?**

Accepting the trust dialog for a parent folder doesn't satisfy this check, and running a `-p` or SDK session doesn't satisfy it either. The `headersHelper not run` message means the folder has no saved trust, so Claude Code skipped the helper, which is a shell command. There are two ways to clear it:

1. Run `claude` in the folder the message names, accept the trust dialog, then run your `-p` or SDK command again. This works outside your home directory; in your home directory, that trust lasts for the current session only.
2. Set `projects["<folder>"].hasTrustDialogAccepted` in `~/.claude.json` by hand, using the exact `projects` key the message prints.